**Q: We're on Claude Team. I can't find "anyone with the link" for sending a design to an outside client. Bug?**

It's the default behavior. On Claude Team and Enterprise plans, links to artifacts (the designs, decks, docs and other standalone outputs you create with Claude) stay inside your organization unless a setting is changed.

Sharing with "anyone with the link" outside the organization becomes available only after an Owner or Primary Owner turns on External sharing in Organization settings > Artifacts. If you don't hold one of those roles, ask someone who does. After that, change the design's sharing on desktop or web, and keep in mind that your client needs a Claude account to open it.